**I read that fast mode works through gateways, so our devices set up by a Claude apps gateway should get it too, right?**

They don't. In Claude Desktop on third-party (3P) 20.10192.0 or later, fast mode in Code sessions depends on a model being marked with `supportsFastMode` in the model list, `inferenceModels`. That setting does work through an LLM gateway that offers fast mode for the model. A Claude apps gateway is different: it supplies the model list to the devices that it configures and can't mark models in that list, so users on those devices can't turn on fast mode.

There is one more place where fast mode stays off. Users can't turn it on in sessions that start through a corporate launcher.